**A spare laptop under the desk at a crossword publisher**

Claude writes small scripts that check puzzle grids for a crossword publisher. To keep those scripts away from production files, the developer runs them on an old laptop that needs regular wiping and restarting.

Claude Managed Agents (beta, header `managed-agents-2026-04-01`) makes that machine unnecessary. A session comes with a sandbox that handles bash, file operations and code execution, so there is no sandbox for the developer to provision. Built-in tools run in it automatically. In Python, the agent receives them through the agent toolset:

```python
agent = client.beta.agents.create(
    name="Grid Checker",
    model="claude-opus-5-6",
    tools=[{"type": "agent_toolset_20260401"}],
)
```

The publisher's client no longer executes those tool calls or relays their output. Custom tools are the exception: the client still runs them when `agent.custom_tool_use` events arrive.